# Forced or prompted: comparing two ways to get an advisor consultation

With the beta advisor tool on the Messages API, an executor model can ask an advisor model for strategic guidance. An application can bring about that call in two ways.

| | Forcing | Prompting |
| --- | --- | --- |
| Mechanism | The `tool_choice` parameter | Instructions to the executor |
| Call guaranteed? | The call is forced on that request | No |
| When to use | Executor and thinking mode allow it | Forcing isn't possible |

Forcing takes one request field, named `toolChoice` in Java and PHP and `ToolChoice` in C# and Go:

```json
{"tool_choice": {"type": "tool", "name": "advisor"}}
```

Two conditions turn this into a `400 invalid_request_error`. One is an executor model that rejects forced tool use. The other is manual extended thinking (`thinking: {type: "enabled"}`) where adaptive thinking could have been used instead.

Prompting depends on the executor's family. Opus executors have a dedicated approach for increasing advisor calls. All other executors use the mid-conversation nudge, a short reminder sent as a user message when the advisor hasn't been called yet. Since a prompt can be ignored, measure the real call rate, for example by counting `server_tool_use` blocks named `advisor`.

That measurement also settles a caching question. Adding `"caching": {"type": "ephemeral", "ttl": "5m"}` to the `advisor_20260301` tool definition caches the advisor's transcript within a conversation. At two or fewer calls per conversation the write costs more than the reads recover. Around three calls it breaks even, and it improves beyond that, so it belongs in long agent loops and stays off for short tasks.